**Q: Who holds the data from a Claude Managed Agents session, and does EFS change the answer?**

Anthropic stores it, and Enterprise Frontier Safeguards (EFS) doesn't change that. Each Claude Managed Agents session's data, prompts and responses included, is stored by Anthropic.

EFS is the offering that lets an organization bring its own storage and do its own review, but it doesn't cover session data. An EFS workspace can still run sessions if you use Claude Platform directly rather than through a cloud provider, use EFS for your own organization rather than offering it to customers, and have no user profile attached. Meeting those conditions lets the session run, and its data remains outside what EFS covers.